**Numbers for a budget meeting about product descriptions**

An online furniture shop generates catalog copy with the Claude API. The finance lead wants to know what turning the model's exertion up or down would do to usage, and the product lead wants to know how long editors would wait. The developer has only impressions from a few unrelated test runs with different prompts.

Claude's effort levels can be compared directly. The developer picks one prompt, such as the request for a walnut desk description, and sends it at every effort level. For each run, two measurements are recorded: the tokens used and the time taken. Because the prompt stays the same, the rows of the resulting table can be read against each other, with tokens for the finance lead and time for the product lead.

Anthropic's thinking example "Comparing effort levels" runs this experiment.